**Side effects of `prefix_mismatch_behavior: "drop_block"`**

This Claude API beta setting (`thinking-binding-controls-2026-08-01`) keeps requests succeeding after a history edit by dropping invalidated `thinking` blocks. Its side effects:

- The prompt cache is invalidated from the first dropped block onward.
- The model can spend more output tokens working out reasoning it can no longer read, on every turn if something changes on every turn.
- Output quality and latency can be affected.

Run evals on your own workload before relying on it.